**Once I kick off the sox-testing skill, what order does the work go in at the start?**

The workflow of the sox-testing skill, from the Finance & Accounting plugin in Anthropic's anthropics/knowledge-work-plugins repository, opens with four steps. First, it identifies the controls to test for the chosen control area and lays them out in a control matrix. Second, it determines the sample size from each control's frequency and risk. Third, it generates the sample selection, choosing items from the population by a random, systematic or targeted method. Fourth, it creates a testing workpaper template for each control. Further steps come after these four.